One call to `POST /v1/organizations/users/{user_id}/sign_out` (Admin API, beta) signs a Claude Enterprise member out everywhere, but it may need repeating after a device is lost. Send it again after 5 minutes in two cases: the audit log export or Activity Feed shows a sign-in after the first request, or the person was signing in to an app such as Claude Code. If the request can't be sent, use **Sign out everywhere** again. The repeat also ends any session the member has started since, so tell them beforehand.